**Header present, tool version still refused on Claude Opus 5.5**

A 400 on a computer use request doesn't always mean a beta header is missing. The Claude API refuses a computer use tool version that the model doesn't accept even when that version's header is attached. Claude Opus 5.5 shows this: on the Claude API, it turns away `computer_20251124` with an `invalid_request_error` whose opening words are `'claude-opus-5-5' does not support tool types: computer_20251124.` Changing the tool version, not the headers, is what resolves it.